To tell a scheduler or cloud-provider fault from a fault in one group of CI runners, compare queue age and available runners per class. Trouble everywhere implicates the scheduler or the provider, whereas trouble in a single class implicates its image, instance type or pool config. Anthropic's anthropics/oncall-kit writes the lookup against `{{metrics}}`, its placeholder for a team's metrics source:

```
(query: {{metrics}} → runner.queue_age by class, runner.available by class)
```

In the kit's fictional runner-infra reference this step is named "Scope by runner class".